**Q: My Claude Agent SDK run finished with a `total_cost_usd` higher than the `max_budget_usd` I set. Is that a bug?**

That's expected behavior. Claude Code compares spend with the cap (`max_budget_usd` in Python, `maxBudgetUsd` in TypeScript) after model responses arrive, because each response's cost comes from the token usage the API returns with it. The response that reaches the cap therefore still completes, and its cost counts toward `total_cost_usd`.

The overshoot can be up to the cost of that one response, plus anything that subagents still running at that moment spend before they stop. Leave headroom for this by setting the cap below the amount you really can't exceed.